**I thought `ant beta:sessions connect` was just a log tail. Someone said it opens the graphical viewer too. Who's right?**

You are each describing one of its two uses. For a Claude Managed Agents session (beta), this `ant` CLI command covers both:

```
ant beta:sessions connect
```

You can use it to follow the session in your terminal, or to open the session viewer. That viewer is the same one the Claude Console provides, with its timeline minimap, transcript, and Inspector side panel, and it is accessible only to Developers and Admins. Pick the terminal mode when you want to stay at the command line, and open the viewer when you want to click through events, tools, and threads.